An engineer on an internal tools team has a timer that re-fetches the tool list from a Model Context Protocol (MCP) server every minute, just in case something was added. Most fetches return nothing new, and real changes show up late.

MCP's Streamable HTTP transport, revision 2026-07-28, offers `subscriptions/listen` for server-initiated change notifications. The client POSTs a `subscriptions/listen` request that includes a notification filter. The server's reply is a long-lived Server-Sent Events (SSE) stream.

Only the notification types that the client opted in to arrive on that stream. The engineer can opt in to `notifications/tools/list_changed` to learn when the tool list changes, and to `notifications/resources/updated` if resource updates matter too. Messages tied to a single request, such as `notifications/progress`, do not appear there. They flow on the response stream of the request they relate to.